**Briefing: safeguards and limits of computer use in Claude Cowork and Claude Code**

*Subject.* Computer use is the Anthropic capability that lets Claude control a user's browser, mouse, keyboard, and screen to complete tasks in Claude Cowork and Claude Code.

*Automatic safeguards.* Anthropic says it built the capability with safeguards that minimize risk, including prompt injection, an attack in which planted instructions try to redirect the model. While Claude is using the computer, Anthropic's system automatically scans activations within the model (its internal signals) to detect such activity.

*User controls.* The person whose computer is in use can stop Claude at any point. Anthropic also states that Claude "will always request permission before accessing new applications."

*Remaining risk.* By Anthropic's account, computer use is still early when set beside Claude's ability to code or interact with text. Claude can make mistakes, and threats are constantly evolving even as the company continues to improve its safeguards.

*Recommended practice.* Anthropic advises users to start with the apps they trust and not to work with sensitive data. Some apps are off-limits by default for the same reason.

*Reason for the early release.* Anthropic offered the capability as a research preview and gave this explanation: "We're sharing it early because we want to learn where it works and where it falls short—just like we did with Claude Cowork."